A lawyer who defends a trucking company from inside its legal department has just added a litigation plugin to Claude. He worries that it will write like a plaintiff's firm and will know nothing about how much risk his company accepts or how his team likes documents to read.

The Litigation Legal plugin includes cold-start-interview for this starting point. Its listing calls it the house cold-start for the plugin. The interview branches in two ways. The first is role: in-house, firm associate, or solo. The second is side: plaintiff, defense, or both. He would follow the in-house and defense branches, while a firm associate who brings and defends cases would choose firm associate and both. The interview also captures risk calibration, landscape and house style, and two of those match his worries directly.